**Q: We already have an Admin API key for our Anthropic organization. That should be enough to manage federation issuers and rules, shouldn't it?**

It isn't. The federation endpoints of Anthropic's beta Organization API do not accept Admin API keys. They require an OAuth access token with the `org:admin` scope. The requirement covers the federation issuer endpoints under `/v1/organizations/federation_issuers`, the federation rule endpoints under `/v1/organizations/federation_rules`, and the federation rule workspace endpoints under `/v1/organizations/federation_rules/{federation_rule_id}/workspaces`. It applies to reads, such as listing issuers, as much as to creating, updating or archiving. You can get the token from a workload identity federation (WIF) rule or by running this command:

```
ant auth login --scope org:admin
```